**Where to begin with a downloaded case**

A mechanical engineer named Tomas has a business case study saved on his laptop. He isn't interviewing anywhere yet; he wants to learn how consultants break problems apart, and he doesn't know what to type first.

Starting case practice with Claude takes two things. Tomas uploads the practice case study, and he tells Claude what he is working toward. That goal might be interview prep, skill development, or learning proven frameworks, which are the structured methods used to analyze a case.

For Tomas, the opening message accompanies the uploaded file and states the aim plainly: "I've uploaded a practice case. I'm not preparing for an interview; I want to learn proven frameworks." A classmate facing recruiters would upload a case in the same way and name interview prep as the goal.